**Configuration changes that arrived together**

Turning prompt suggestions on or off in Claude Code is done with a toggle inside `/config`, a command that can also be reached by typing its alias, `/settings`. On Bedrock, token counting and inference profile listing began honoring the environment variable `ANTHROPIC_BEDROCK_BASE_URL`. Anthropic's changelog places all three changes, the toggle, the alias and the Bedrock behavior, in Claude Code 2.0.71.